**Q: On my Mac, Claude Code's computer use wants access to Finder before it will click the Dock. The Dock isn't even Finder, is it? Why the request?**

For computer use access, Dock clicks fall under the Finder grant. Computer use is the feature that lets Claude click in apps on your screen. Claude Code 2.1.243 (August 25, 2026) changed it on macOS so that three kinds of click require granting Finder: clicking the desktop, clicking the Dock, and clicking a Finder window. You grant Finder through the access dialog, like any other app. If a task involves any of those three targets, Finder has to be granted first. The change was specific to macOS.